The **GitHub instance** picker is a control in Claude Tag's dialog for adding a repository to a bundle. A bundle holds repository grants, which make repositories available to Claude in the channels where the bundle applies. The picker shows up after you register a GitHub Enterprise host. Select your host in it to grant repositories that live on that host.